**Searched the Helm values for `mcp-proxy` to configure the proxy in my Claude Platform MCP tunnel. What prefix should I be looking for?**

Look under `gateway.config.*`. The proxy, Anthropic's routing component in an MCP tunnel (research preview on Claude Platform), goes by two names depending on where you meet it:

- `mcp-proxy` is the image name, the Compose service name and the Helm container name.
- `mcp-gateway` shows up in the config path inside the container, `/etc/mcp-gateway/config.yaml`, and it is the name behind the Helm values prefix `gateway.config.*`.

Both refer to the same component, the one that terminates inner TLS, checks upstream IPs against an allowed range and routes requests to your MCP servers by hostname. There is no additional gateway container to deploy.